Checking from code whether a Claude API request hit the prompt cache requires reading the number of tokens served from cache, and the accessor depends on the SDK language. A Java developer calls `.usage().cacheReadInputTokens()`. In Go or C# the value is `resp.Usage.CacheReadInputTokens`, and in PHP it is `$message->usage->cacheReadInputTokens`. Rust, Ruby, TypeScript and Python all read `response.usage.cache_read_input_tokens`. Each expression returns the API's `cache_read_input_tokens` usage field.